Because Claude Code agents do not self-schedule, according to the agent's own file, something outside the agent has to start a daily check of upcoming launches. A calendar block, cron or a team ritual can each serve as the morning reminder. This guidance applies to launch-watcher, the launch-tracker monitoring agent in the Product Counsel Plugin of Anthropic's claude-for-legal repository, which is intended for daily use and looks 30 days ahead when it collects tickets by launch date.